The value `2026-10-21` shows up in the reference curl example for `GET /v1/organizations/me`, the beta Get Current Organization endpoint of the Claude API, which returns the organization associated with the authenticated API key. That date string is sent in a header that the endpoint lists as an optional string, not a required one. The header's name is `anthropic-version`, and in curl it is written:

```bash
-H 'anthropic-version: 2026-10-21'
```